**`incomplete` on `content_block_stop`**

`incomplete` is an optional boolean on the `content_block_stop` stream event of the beta Claude Messages API. It is `true` when the block is left out of `content` because the response stopped, or a fallback model took over, before the block was complete. A `fallback` block that follows has the same `index`. The value is `false` when the block is in `content`. Do not run an incomplete `tool_use` block, and do not parse the input of an incomplete `tool_use`, `server_tool_use` or `mcp_tool_use` block.

```json
{"type": "content_block_stop", "index": 1, "incomplete": true}
```